**What goes in a Managed Agents deployment YAML, and how does it find my agent?**

The key `environment_id` makes me think I have to paste in an ID from somewhere first.

**Answer:** In the Field monitor quickstart for Claude Managed Agents, that key holds a relative file path, and so does `agent`. The deployment file, which sets up the agent's scheduled runs and is named "Weekly field digest", begins like this:

```yaml
name: Weekly field digest
agent: "./agent.md"
environment_id: "./environment.yaml"
vault_ids: []
```

Three more fields follow: `initial_events` carries the opening user message, `schedule` sets the recurring time, and `budget` limits spending. That makes seven top-level fields in this file: `name`, `agent`, `environment_id`, `vault_ids`, `initial_events`, `schedule` and `budget`.